**Q: Clarify plugin for Claude: does it cover lists and outbound campaigns? Which tools?**

Yes. The Claude marketplace listing for Clarify, a CRM integration, says the plugin can create tasks, lists and outbound sequences automatically. Three of its tools deal with lists: get-lists, create-list and update-list. Four deal with campaigns: create-campaign, get-campaign, list-campaigns and update-campaign. The names get-lists and list-campaigns are easy to confuse, since both contain the word "list". The first belongs to the list tools, while list-campaigns belongs to the campaign group. Both groups include a tool for creating and a tool for updating.